To have every `import httpx` in an application hand back `httpx2`, the fork that `anthropic` Python SDK 1.x is built on, put two statements ahead of everything else in the entry-point file. Nothing may load `httpx` or `httpcore` before them. The first statement imports `httpx2`, and the second calls `httpx2.alias_httpx()`.

```python
import httpx2

httpx2.alias_httpx()

# all other imports follow
import httpx  # yields httpx2
from anthropic import Anthropic
```